The director of a bioinformatics core spends much of her week fielding requests from other labs to run their analyses. She asks whether work saved by one team can lighten that load for everyone.

Anthropic's Claude Science adoption roadmap says that skills, such as a lab pipeline wrapped so future sessions inherit it, compound across groups. Its reason is that so much computational biology shares structure: a single-cell skill built in oncology is most of the way to one built in immunology.

In the scale phase, the last of three, the roadmap expects several results. New hires start on day one with the lab's encoded pipelines rather than building them from scratch. Skills are shared across therapeutic areas. And "can someone help me run this" requests to the bioinformatics core decline. These are the roadmap's expectations once skills from the pilot are rolled out to additional groups.